**Reading a plugin option from a shell-form hook in Claude Code**

A Claude Code plugin hook that runs through a shell, because it omits `args`, may still need one of the plugin's option values. There are two routes. The first is to add `args` and turn the hook into exec form, the only form that substitutes `${user_config.*}`. The second keeps shell form and reads the value from the environment: a `webhook_url` option is available as `$CLAUDE_PLUGIN_OPTION_WEBHOOK_URL`, following the general pattern `$CLAUDE_PLUGIN_OPTION_<KEY>`.